**Total TPM for a Claude Code organization**

Total TPM is the number of tokens per minute that a Claude Console (API) organization requests for all of its Claude Code users together. Calculate it by multiplying the recommended TPM per user by the number of users. For 200 users, an organization might request 20k TPM each, which gives 200 × 20,000 = 4 million total TPM. If unusually high concurrent usage is expected, such as live training sessions with large groups, the allocation per user may need to be higher than the recommendation.